A tech lead has outgrown a bare agent. He wants to see how one is declared in code together with outside tool servers, stored memory and a tool of its own, all in a single configuration. The Anthropic Terraform provider, which manages Claude Managed Agents resources as code, has such an example: `coding-agent`, located at `examples/managed-agents/coding-agent/` in the anthropics/terraform-provider-anthropic repository.

It creates an agent with MCP servers, a vault, a skill, a memory store, and a custom tool. By comparison, the Managed Agents `quickstart` example creates an environment and an agent.

Like every example in the directory, `coding-agent` is a complete configuration that he can copy and run. He needs an API key or profile for the target workspace, sets `TF_VAR_organization_id`, and runs `terraform init` and `terraform apply` in the example's directory. Terraform state and saved plans hold the configuration in plain text.